**Q: Is there a switch in the Claude API that makes tool arguments come back in the shape I defined?**

Yes, the feature is called strict tool use. You turn it on for an individual tool by setting `strict: true` in that tool's definition. Every tool has an `input_schema`, a JSON Schema describing the arguments it accepts, and strict mode makes the inputs that Claude generates for the tool follow that schema. The practical result is that your functions receive correctly typed arguments: a parameter declared as an integer arrives as an integer. The guarantee of schema conformance applies when the response's stop reason is `tool_use`, so check the stop reason before you pass the arguments to your code.